**What fails the prefix check**

The prefix check is a test that a Claude API request can fail on models with preserved thinking, such as `claude-opus-5-6`. Three kinds of edit put a request at risk: a different `system` prompt, a different `tools` list, or a modified earlier message. Any of them can invalidate the thinking produced after the edited content, and the request can then receive a 400 error. An application passes by treating the conversation as append-only. Everything already sent is resent as it was, each update is added at the end, and that update remains in all later requests.